**How many credentials fit in a Claude Tag Bundle before requests fail?**

A Bundle accepts credentials only up to its credential limit. Once it holds as many as it can, the Claude Tag API (in beta, for Claude Enterprise organizations only) refuses with status `400`. A setup script that keeps adding credentials to one Bundle can recover by freeing a slot, which means deleting a credential first, or by switching to a different Bundle. The script can recognize this case by checking `error.details.error_code` for `credential_limit_exceeded`.